A backend that connects to Zoom Realtime Media Streams (RTMS) by manual WebSocket, without the SDK, has to compute its own signature. The zoom-rtms skill from the partner-built Zoom plugin in anthropics/knowledge-work-plugins first picks the identifier, `session_id` for Video SDK or `meeting_uuid` for meetings and webinars. The message `${clientId},${idValue},${streamId}` is then hashed with HMAC-SHA256 under the client secret and hex-encoded, all inside `generateSignature`.

```javascript
function generateSignature(clientId, idValue, streamId, clientSecret) {
  const message = `${clientId},${idValue},${streamId}`;
  return crypto.createHmac('sha256', clientSecret).update(message).digest('hex');
}

const { server_urls, rtms_stream_id } = payload;
const idValue = payload.meeting_uuid || payload.session_id;
const signature = generateSignature(CLIENT_ID, idValue, rtms_stream_id, CLIENT_SECRET);
```